**Do Fable and Mythos get interleaved thinking, or just the newest release of each?**

Several versions of each family support interleaved thinking, which is Claude's reasoning about a tool result before the next call or the answer.

On the Fable side, the supported IDs are `claude-fable-5-2`, `claude-fable-5-1` and `claude-fable-5`. On the Mythos side, they are `claude-mythos-5-2`, `claude-mythos-5-1`, `claude-mythos-5` and `claude-mythos-preview`. That makes seven models in total.

The feature is part of adaptive thinking, on by default in the Messages API and always on in Managed Agents. The requirement for deprecated extended thinking plus a beta concerns Claude Opus 4.5 and Claude Haiku 4.5, not these models.